Cyera's marketing team, which runs more than 1,000 events a year, used Claude Cowork to prepare for an event in New York. With Cowork it queried Salesforce for every tri-state opportunity and contact, built a 3,500-person list matching the target demographic, and reached out to every salesperson and their manager. Anthropic's case study of the cybersecurity company reports that registrations went from 105 to more than 400 overnight.